# Questions about collector compatibility with the Claude apps gateway

**Which backends can receive Claude Code telemetry from the Claude apps gateway?**
Any backend compatible with OpenTelemetry can be listed under `telemetry.forward_to`. The gateway passes along OpenTelemetry Protocol (OTLP) data whether it is encoded as protobuf or as JSON.

**Can the collector live in the same cluster as the gateway?**
Yes, in either of two arrangements. Serve the collector over HTTPS at an internal address of its own, or deploy it as a sidecar and set `CLAUDE_GATEWAY_ALLOW_LOOPBACK=1` in the gateway's environment.

**What if the collector accepts only cumulative metrics?**
Change what Claude Code sends, since the gateway relays the default delta metrics as they are. For terminal sessions, use the `env` block under a managed policy's `cli` or `code` key:

```yaml
cli:
  env:
    OTEL_EXPORTER_OTLP_METRICS_TEMPORALITY_PREFERENCE: cumulative
```

**Does the policy setting reach Claude Desktop sessions?**
Code tab sessions under a `code` policy read the policy's `env` block once the conditions for `code` settings are met. Two kinds of session read the client-side managed settings on the machine where they run: Code tab sessions under a `cli` policy and Cowork sessions on the user's machine. For a Code tab session over SSH, that machine is the remote host.

**Is editing a machine's managed settings enough?**
No. The highest-priority source on that machine also needs `parentSettingsBehavior: "merge"`. Without it, the egress allowlist disappears from Code tab sessions under a `cli` policy, and other policy that Claude Desktop passes as parent settings disappears from those sessions and from Cowork sessions.